**Counting tokens, cost, and sessions in a backend**

Counters for cost, tokens, sessions, tool decisions, and lines of code arrive in an observability backend through the OpenTelemetry metrics signal of the Claude Agent SDK. Getting them involves no beta flag, so `CLAUDE_CODE_ENHANCED_TELEMETRY_BETA` can stay unset. With `CLAUDE_CODE_ENABLE_TELEMETRY=1` in place, the variable that turns these counters on is `OTEL_METRICS_EXPORTER`, given the value `otlp`.

```typescript
const otelEnv = {
  CLAUDE_CODE_ENABLE_TELEMETRY: "1",
  OTEL_METRICS_EXPORTER: "otlp",
};
```